**Q: We already know Chat, the API and Claude Code. What would Claude Cowork add for a company like ours?**

Claude Cowork, which executes multi-step knowledge work that users delegate to it, sits alongside Chat in Claude.ai, the API, and Claude Code in the Claude product lineup. For enterprises, a combination of four things sets it apart:

- Access to local files, which requires the Claude Desktop app.
- Connectors to tools your teams already use, such as Slack, Google Workspace, and M365.
- A plugin ecosystem of repeatable workflows that your organization can curate and govern.
- Scheduled tasks that run on a cadence.